**Decision guide: where Anthropic Sandbox Runtime's protections stop**

Anthropic Sandbox Runtime (srt), a beta research preview, restricts a process's filesystem and network access. These four questions locate some edges of that protection.

**Is the Linux host x64 or arm64?** If so, Unix socket blocking needs no compilation tools or external dependencies at runtime, because pre-built static `apply-seccomp` binaries and pre-generated BPF filters are included. Other architectures are not currently supported. There, set `allowAllUnixSockets: true` in the configuration to sandbox without Unix socket blocking.

**Could the command receive a Unix socket it did not create?** The Linux seccomp filter stops creation of new Unix sockets. It does not stop operations on socket file descriptors inherited from a parent process or passed via `SCM_RIGHTS`. The srt README considers creation blocking sufficient against unauthorized inter-process communication for most sandboxing scenarios.

**Does the domain allowlist include a broad domain?** The README warns that exfiltration vectors may remain even with an allowlist. A process allowed to reach `github.com` can push to any repository. A custom MITM (man-in-the-middle) proxy with proper certificate setup can prevent this by inspecting and filtering specific API calls.

**Do you need more than domain rules?** The README's "Bring Your Own Proxy" option substitutes your proxy for the built-in ones. It enables inspecting and modifying traffic, filtering logic beyond simple domain allowlists, and audit logging of all network requests. The example uses mitmproxy:

```bash
mitmproxy -s custom_filter.py --listen-port 8888
```

One condition applies: the README notes that the new configuration format does not yet support custom proxy configuration, which will be added in a future release.